An MCP client, in an application built on the Model Context Protocol (MCP), is the part that lets the application's own code communicate with an MCP server and access the functionality that the server offers. It acts as a bridge, with the application logic on one side and the server on the other. When an application wants Claude to work with a server's tools, the code reaches those tools by going through the MCP client.